**Q: Running this in my shell, and the plugin enabled in `./shared` doesn't load. Why?**

```shell
claude --setting-sources user --add-dir ./shared
```

With only the `user` setting source on, Claude Code reads neither settings file in `./shared`. Widen the list to match the file whose `enabledPlugins` entry holds the `true`.

For `./shared/.claude/settings.json`:

```shell
claude --setting-sources user,project --add-dir ./shared
```

For `./shared/.claude/settings.local.json`, which needs both `project` and `local`:

```shell
claude --setting-sources user,project,local --add-dir ./shared
```

On Claude Code v2.1.319 or later, an interactive terminal session also needs saved trust for `./shared` before it reads `true` entries. You save it by starting a session in that directory and accepting the workspace trust dialog.